**Skills compared with prompts**

Skills in Claude Managed Agents (beta) are reusable, filesystem-based resources that load on demand. Prompts differ: they are conversation-level instructions for one-off tasks. Because a skill can be reused and loads when needed, it eliminates the need to provide the same guidance repeatedly across multiple conversations.